`allowUnsandboxedCommands` is a sandbox option in the Python Agent SDK, `True` by default, that lets the model ask to run a command outside the sandbox. The model makes the request by putting `dangerouslyDisableSandbox: True` in the tool input, and Claude Code then evaluates permissions for it. A command that runs with this flag has full system access. Your `can_use_tool` handler, the permission callback given to `ClaudeAgentOptions`, needs to validate such requests carefully.

```python
sandbox_settings = {
    "enabled": True,
    "allowUnsandboxedCommands": True,  # model can request unsandboxed execution
}
```